While reading traffic logs for a travel-booking assistant, a backend developer named Kofi notices that every real call is preceded by another one asking the server what it supports. A teammate added it after learning that the protocol is stateless, reasoning that nothing could be remembered between calls.

The extra call is `server/discover` in the Model Context Protocol (MCP), version `2026-07-28`, and it does not have to be repeated. The discovery response is typically cacheable, so a client can reuse it instead of performing the discovery flow for every request. Statelessness describes the server, which infers nothing from previous requests. What each request must carry is its `_meta` field with the protocol version and client capabilities.

Kofi can store the response and read its caching fields. An example response has `"ttlMs": 3600000`, a freshness hint in milliseconds, and `"cacheScope": "public"`, which indicates who may reuse it.